**Setup tokens** and **Connect tokens** are the two lists on a Claude Enterprise MCP tunnel's page where an Owner looks for a leaked credential. The partial **Token** value identifies the right entry, and that entry's three-dot menu holds **Revoke**. Revoking a connect token has a cost: every cluster or host that uses it is disconnected, and stays that way until it receives a new token.